An engineer working on a contract-drafting tool searches the Claude API request fields for a flag that makes the agent split big jobs across parallel helpers for a whole session. She finds nothing and assumes she lacks access.

No such parameter exists. An orchestration mode, the session switch that makes fan-out to parallel subagents the default, is assembled from three documented pieces:

1. **An effort level.** Requests use a documented value such as `xhigh`, set at the top level of the request.
2. **A mode reminder.** A mid-conversation system message announces the mode, refreshes it every several turns, and announces its end.
3. **Standing consent.** The orchestration tool's description tells the model that, while the mode is on, it should write and run a workflow for each substantive task without asking.

Her one prerequisite to check is that her model and platform support mid-conversation system messages.